An office manager named Ruth was given a terminal chatbot that a developer built from the C# `QuickstartClient` sample. She pressed Enter on a blank line, got the prompt again, and asked how to leave the program properly.

`QuickstartClient` is a Model Context Protocol (MCP) client: it passes her questions to Claude along with the tools of an MCP server. Its chat loop explains both behaviors:

```csharp
while(Console.ReadLine() is string query && !"exit".Equals(query, StringComparison.OrdinalIgnoreCase))
{
    if (string.IsNullOrWhiteSpace(query))
    {
        PromptForInput();
        continue;
    }
    // send the query to Claude, print the reply, then prompt again
}
```

Each query is read with `Console.ReadLine()`. Empty or whitespace-only input is skipped, and `PromptForInput()` prints "Enter a command (or 'exit' to quit):" and a `> ` prompt again. Typing `exit` ends the loop, and the comparison ignores case, so `Exit` and `EXIT` work too.